A parcel-delivery company runs agents that resolve address problems around the clock, and its developer has been searching for the spending threshold at which Claude API prices drop automatically.

Volume discounts do not work from a fixed schedule. They might be available to high-volume users and are negotiated case by case, while standard usage tiers pay the listed model prices. Until something is agreed, the forecast should use list rates.

To open that conversation, a high-volume agent application like this one can contact Anthropic's enterprise sales team at https://claude.com/contact-sales about custom pricing. Enterprise customers can also email sales@anthropic.com.

If the company's university partner later studies routing with the Claude API, academic and research discounts might be available to it. Neither kind of discount is guaranteed.